The training team at a railway operator writes a how-to card for each Claude add-on that appears in the company. Their script remembers when it last ran and asks only for add-ons created after that moment. Twice now, staff have found an add-on with no card.

The script calls `GET /v1/organizations/plugins`, part of the Plugins API for Claude Enterprise organizations, with `created_at[gt]`. That filter is unreliable for spotting arrivals, because a plugin might enter the list with a `created_at` earlier than the previous run. The dependable method is to fetch the full list and compare its `id` values with the ones saved last time. In the Python SDK, using an Enterprise Admin API key with `read:plugins`:

```python
client = anthropic.Anthropic()

current_ids = {plugin.id for plugin in client.organization.plugins.list(limit=20)}
new_ids = current_ids - previous_ids  # previous_ids: the set saved by the last run
```

The script then stores `current_ids` for the next comparison.